**Our cleanup script keeps retrying a Compliance API project delete with backoff and keeps getting `organization_compliance_restricted`. How long should we wait?**

Stop retrying. This code, returned in `error.details.error_code` on a 403 `permission_error`, means that one of the organizations your key reaches has compliance settings that forbid deleting this kind of project through the Compliance API. It can appear when deleting a project in the new projects experience or one of its files. For a project, the body says:

```text
One of the organizations your API key reaches has compliance settings that do not allow this kind of project to be deleted through the Compliance API, so this request cannot tell whether the project exists. Nothing was deleted.
```

If the content has to be removed, contact your Anthropic representative.